Does the Anthropic SDK's default API version, `2026-10-21`, affect code that reaches Claude on Amazon Bedrock by calling `InvokeModel` from Boto3 or another AWS SDK? It does not. The default is something the latest Anthropic SDK sends, including through Bedrock. With an AWS SDK, the developer chooses the version and places it in the request body under `anthropic_version`.